**Q: Our marketplace pins a lot of external plugins, and I'm nervous about automating updates. If an upstream author pushes something broken, won't bump-plugin-shas just move our pin to it?**

Not if the new commit fails validation. For each stale entry, the `bump-plugin-shas` action in anthropics/claude-plugins-community clones the plugin at the new SHA and runs `claude plugin validate` on it, the same check that step 30 of the companion `validate-plugins` action runs. Entries that pass are updated in `marketplace.json`. Entries that fail are skipped, so they keep their old pin, and they are listed in the run summary. The number of stale entries handled is also capped by the `max-bumps` input, which defaults to 20 per run.